**`end_turn` after a `tool_result` in the Wolfram Alpha recipe**

`end_turn` was the stop reason of Claude's second response in the population example of the Claude Cookbook's Wolfram Alpha recipe (April 3, 2024; Python SDK, `MODEL_NAME = "claude-haiku-5-5"`). That response held one text block containing the answer. The first response had stopped with `tool_use`, requesting the `wolfram_alpha` tool. Between the two, the application ran the query and sent the output back in a user message:

```python
{
    "role": "user",
    "content": [
        {
            "type": "tool_result",
            "tool_use_id": tool_use.id,
            "content": str(tool_result),
        }
    ],
}
```